**With keep-alive logic switched on but nobody ever pausing, am I paying any overhead?**

None. Keep-alive requests exist to refresh the 5-minute prompt cache during a pause, so a session without pauses sends no extra requests and matches the plain 5-minute setting.

You may still see different totals if you compare two such sessions. In Anthropic's Claude Sonnet 5.5 triage runs of September 24, 2026, the no-pause keep-alive session and the no-pause 5-minute session differed by as much as 23% within a single run, even though the two configurations are equivalent. That shows how noisy session cost is: each of Anthropic's cells averages about three sessions, and a difference of a few percent between those averages is not a clear effect.